**Q: I've run Claude Code for a while with standalone skills, a couple of hooks, and an MCP server. At what point is a plugin worth it?**

A plugin makes sense once you want several skills, subagents, hooks, or MCP servers packaged as one unit. The reasons differ depending on which side you're on. Install a plugin to get a setup that someone else built, with one command and with updates from its marketplace, the catalog that lists it. Make a plugin when you want to share your own setup, install it in many projects, or publish versioned releases. If none of those apply, your standalone components can stay as they are, since each of them works in Claude Code without a plugin.